The `from` argument of a Terraform `removed` block holds the address of the resource block being replaced. For a Claude Tag Slack channel declared as `resource "anthropic_beta_claude_tag_slack_channel" "incidents"`, that address is `anthropic_beta_claude_tag_slack_channel.incidents`. The nested `lifecycle` block sets `destroy = false`, so Terraform releases the channel and Claude Tag keeps it.

```hcl
removed {
  from = anthropic_beta_claude_tag_slack_channel.incidents

  lifecycle {
    destroy = false
  }
}
```

The resource type belongs to Anthropic's Terraform provider and calls the Claude Tag API, which is in beta and limited to Claude Enterprise organizations.